**Share, defined**

"Share" is the figure that a measured latency search on a Claude API workload attaches to each kept change, meaning each change that did its job on the eval. It is found by taking that single change out of a chosen result, leaving everything else on, and recording the movement in three quantities: seconds, quality and cost per task. A share is therefore not a slice of a fixed total. Changes interact with one another, so summing the shares of all kept changes may give a number different from the result's whole gain.